**Q: Why would the lbo-model skill have Claude stop and check in with me repeatedly instead of handing over the finished LBO in one go?**

Because later sections of a leveraged buyout model depend on earlier ones. The lbo-model skill in Anthropic's anthropics/financial-services repository points out that catching a mistake in Sources & Uses after the returns are already built means rework everywhere. It therefore tells Claude to work section by section: complete one section fully, show you what was built, run that section's verification checks, and get your confirmation before moving to the next. Building the entire model end-to-end and then presenting it is explicitly ruled out.